**Connect tokens** is the part of an MCP tunnel's page in claude.ai where a new connect token is created for Claude Enterprise. An Owner, meaning someone with the Owner or Primary Owner role, reaches the tunnel's page from **Organization settings > Tunnels** at https://claude.ai/admin-settings/tunnels. Every token needs a name of its own, so include the date in the name of the new one.